When a turn picks up after a restart interrupted an earlier one, certain stream events in the TypeScript Agent SDK carry a `resume_reason` string. These are the same events on which Claude Code has set the user message fields, which can happen at two points: the turn's first event that is not a ping, and any later point where the turn starts answering a different message. Those fields are `user_message_uuid` and `user_message_uuids`. All three are optional members of `SDKPartialAssistantMessage`, which requires `includePartialMessages` to be true, so code should allow for their absence.